**Claude Tag memory: organized by channel**

Claude Tag memory is the set of notes that Claude keeps while working in Slack channels, and it belongs to the channel, not to any individual. Every channel has its own notes, whether the channel is public or private. Inside a channel, those notes aren't sorted by person, so an entry saved at one member's request becomes part of the channel's memory. One-to-one direct messages are handled apart from this: Claude keeps separate notes for each such conversation.